**Three situations that trigger an agent without a direct ask**

After the assistant authors database access code, a check for SQL injection and other database-layer risks should come before the task is called done; that illustrates proactive triggering. When a user calls existing code confusing, the complaint counts as an implicit request to refactor for readability. Once the assistant has made multiple edits to test files, confirming that they still meet quality and coverage standards before continuing shows a tool-usage pattern. All three examples of Claude Code agent scenarios appear in `triggering-examples.md`, a reference in the agent-development skill of Anthropic's plugin-dev plugin.